A developer prototyping with the Claude Agent SDK may trust Claude's code changes and want them applied without an approval prompt, while other actions, such as Bash commands that aren't filesystem operations, stay under normal permissions. The same need comes up for an agent confined to an isolated directory, where faster iteration is the goal. The permission mode for this case is `acceptEdits`, which a TypeScript app selects through `permissionMode`:

```typescript
import { query } from "@anthropic-ai/claude-agent-sdk";

const q = query({
  prompt: "Help me refactor this code",
  options: { permissionMode: "acceptEdits" }
});
```